Priya administers a university lab's compute server, which graduate students reach from Claude Desktop over SSH. She wants nobody, human or AI, to be able to alter the shared reference datasets. Her plan is a guard script from a plugin, installed centrally on the server, that rejects such commands.

Copying a plugin's hook into Claude Code managed settings on the remote machine does let it block actions in SSH sessions, but it doesn't make the hook tamper-proof. The hook runs under each user's own login. A student can get around it, and so can Claude wherever it is allowed to change that student's files. The hardening steps for the copy, such as administrator-only write access to the scripts, don't change this.

For a limit that users can't lift, Priya uses the server's own accounts and permissions, for example by denying students' accounts write access to the datasets.